**Member-owned plugins: Git-synced updates and the content scan**

Member-owned plugins that receive Git-synced updates were affected by a Claude Platform change dated January 7, 2027. From then, such an update could wait for its content scan. During the wait, the member kept the plugin version that they already had. The change was stated for updates synced from Git to plugins that members own.